# Five mistaken beliefs about ZDR for end customers who apply to Anthropic

Anthropic tells some platforms that their customers ("end customers") apply directly to Anthropic for zero data retention (ZDR) on Covered Models. Such a platform runs two workspaces, one with ZDR and one with 30-day retention, and creates a Claude API user profile for each end customer. These five assumptions lead to mistakes.

**"Approved means covered."** Anthropic's approval doesn't reroute any requests. ZDR applies only after the platform moves the end customer's traffic to the workspace with ZDR, and the platform should tell the end customer so.

**"A misrouted request would fail."** A request sent through the wrong workspace returns no error. A successful response therefore says nothing about whether the end customer is still approved, and each user profile's status has to be checked on a schedule.

**"Approval is final."** Anthropic can withdraw it. Once the `data_retention_exemption` status on the user profile is no longer `active`, that end customer's requests return to the workspace with 30-day retention.

**"One list call can audit everybody."** The call that lists user profiles doesn't return the status. Each profile must be retrieved by its ID. The retrieval should carry no beta whose name starts with `user-profiles-`, because some of those betas leave the status out.

**"On a cloud platform, everything happens in the cloud."** A platform that serves Claude through Amazon Bedrock, Microsoft Foundry, or Claude Models on Google Cloud (Google managed) still creates user profiles and enrollment links from an organization on the Claude API. It contacts its account team before accepting the Platform Zero Data Retention terms, because the team might need to set up access first.